A deal team that wants to split verification work among its members should get the review grid in Google Sheets, which handles concurrent review better than a local `.xlsx` file, according to Anthropic's corporate-legal plugin. A second benefit applies if the documents are stored in Drive, as virtual data room (VDR) exports and internal repositories commonly are: the name on each row can link natively to its file, a pattern called click-to-source. Both points come from the tabular-review skill's Google Sheets output spec in the claude-for-legal repository.